**Q: I assume alts-brief checks my portfolio platform for the client's alts target before it asks me. Correct?**

Correct. The alts-brief skill in Anthropic's Claude for Financial Advisors plugin tells Claude to check the connected portfolio platform first for the investment policy statement (IPS) or model target allocation to alternatives. If the platform exposes target allocations or IPS bands, Claude uses them and cites the platform. Not every platform surfaces targets even when it holds them, so if nothing comes back, Claude asks the advisor for the target or accepts a pasted IPS. The brief must then say where the number came from, because a target an advisor supplied from memory carries different weight than one read from the system of record.